A freelance engineer, Ingrid, inherits an Electron app built on the Zoom Meeting SDK. Event handlers are scattered across dozens of files, teammates keep calling methods incorrectly, and failure reports contain nothing she can trace. She wants a short plan for the cleanup.

The Zoom plugin, a partner-built Claude plugin in Anthropic's knowledge-work-plugins GitHub repository, offers three recommendations in its implementation guidance for Meeting SDK Electron apps. First, centralize callback routing in one internal event bus, a single place in the app through which the callbacks pass. Second, use typed wrapper methods per module, which the guidance recommends to reduce invocation mistakes. Third, log SDK return codes consistently for diagnostics.

Each recommendation matches one of Ingrid's problems. The event bus replaces the scattered handlers, typed wrappers for modules such as audio or chat address the incorrect calls, and consistent logging gives her return codes to read when something fails.